Covered Models is the name of a group of models that is subject to restrictions under zero data retention (ZDR) on Claude Platform. The Messages API, which generates Claude responses through standard calls, has the ZDR status "Eligible (restrictions apply to Covered Models)". Its eligibility is therefore qualified and depends on which model a request uses.